An asterisk in the port position of a registered redirect URI lets a desktop or CLI app using signing in with Claude (beta) accept the callback on any port:

```
http://localhost:*/callback
```

The wildcard belongs in the registration. In the `redirect_uri` parameter, the app sends the real port, for example `http://localhost:8123/callback`. The local hosts allowed are `localhost`, `127.0.0.1` and `[::1]`, for apps of either client type.